**Q: Which PKCE challenge method for an MCP client?**

Use `S256`. The Model Context Protocol (MCP) authorization specification, version 2026-07-28, states that MCP clients MUST use the `S256` code challenge method when they are technically capable of it, as required by OAuth 2.1 Section 4.1.1. PKCE is the mechanism in which the client creates a secret verifier-challenge pair so that only the original requestor can exchange an authorization code for tokens. The one condition attached to the `S256` rule is technical capability, so a client that is able to use `S256` is not free to pick another method. MCP clients also MUST verify PKCE support before they proceed with authorization.